**Nightly batch here, with gaps of up to forty minutes between Claude API calls that share one system prompt. Will the cached copy survive that long?**

With the default settings, a forty-minute gap is too long. A prompt cache entry in the Claude API has a time-to-live (TTL) of 5 minutes when `cache_control` is just `{ type: "ephemeral" }`. Adding `ttl: "1h"` to that object on the content block raises the TTL to 1 hour, which covers your gap. In the TypeScript SDK, the `system` field of `client.messages.create` becomes:

```typescript
system: [
  {
    type: "text",
    text: "You are an expert on this large document...",
    cache_control: { type: "ephemeral", ttl: "1h" },
  },
],
```

A longer TTL does not relax the matching rule. Caching is a prefix match, so any byte change in the prefix still invalidates everything after it.